**Ruby: how do I loop over a Claude tool runner and print only the text?**

Call `each_message` on the runner and filter the content blocks with `is_a?(Anthropic::Beta::BetaTextBlock)`. The tool runner is a beta feature of Anthropic's Ruby SDK that executes tools when Claude requests them, and you create it through `client.beta.messages.tool_runner`. The `tools:` argument takes instances of your `Anthropic::BaseTool` subclasses, hence the `.new` calls on `GetWeather` and `CalculateSum`, two tool classes defined beforehand:

```ruby
require "anthropic"

client = Anthropic::Client.new

runner = client.beta.messages.tool_runner(
  model: Anthropic::Model::CLAUDE_OPUS_5_6,
  max_tokens: 1024,
  tools: [GetWeather.new, CalculateSum.new],
  messages: [
    {role: "user", content: "Weather in Kyoto, please. Also add 61 and 12."}
  ]
)

runner.each_message do |message|
  message.content.each do |block|
    puts block.text if block.is_a?(Anthropic::Beta::BetaTextBlock)
  end
end
```

Any block that isn't a `BetaTextBlock` is skipped by the `if` condition.